**Q: None of our sensors hit an alarm before the line stopped, so I assume the sensor data has nothing to tell Claude for Manufacturing's breakdown diagnosis. Right?**

That assumption is mistaken. The breakdown-diagnosis skill in Anthropic's Claude for Manufacturing plugin pulls a sensor window, meaning the readings from a configurable period before the failure, and it instructs Claude to read excursions, trends and step changes in that window, not just threshold breaches.

The skill's own illustration fits your case. A vibration reading that climbed for six hours without ever crossing its alarm limit is, in its words, "a bearing failing in plain sight." A record with no alarms can still contain a steady climb or a sudden jump, and those shapes are what the skill directs Claude to look for.